The brand-style skill in Anthropic's Small Business plugin limits its own scope in two ways. It tells Claude not to re-run the whole onboarding interview, because the skill changes look and delivery and nothing else. It also tells Claude not to restyle old deliverables. A brand or format change applies from that point on, and Claude is never to claim that past documents were updated.